# Worked Example: Survey Results with Claude's Google Sheets Plugin

Analyzing survey results is one of the uses named in the Claude marketplace listing for the Google Sheets plugin. This hypothetical walk-through follows an analyst whose survey responses are stored in a spreadsheet and who has connected Google Sheets to Claude.

**Step 1: Link the file.** With this plugin, Claude works on spreadsheets that the user links to, so the analyst begins by giving Claude a link to the response sheet. Had the analyst wanted the spreadsheet found by name, the listing's instruction is to connect Google Drive as well.

**Step 2: Ask about the data.** The analyst asks in plain language which answer was the most common. Claude can look up values and can summarize and analyze the data to respond.

**Step 3: Extend the sheet.** Next the analyst requests a new tab that holds totals for each question. Claude can add tabs, rows, and columns, write the formulas that compute the totals, and update cells.

**Step 4: Present the results.** The analyst asks for a chart of the totals, a filter on the responses, and formatted headers. Charts, filters, and formatting are all things Claude can build through the plugin.

**Step 5: Decide where the summary lives.** A new tab inside the linked spreadsheet is among the Google Sheets plugin's listed capabilities. A separate, new spreadsheet is a different request: creating new spreadsheets, like finding them by name, calls for connecting Google Drive alongside Google Sheets.